After installing Anthropic's ready-made marketing package in Claude Cowork, a campaign manager notices that the briefs it produces don't follow her team's template, and that "qualified lead" isn't used the way her team defines it. She considers giving up on it.

The mismatch is expected. What she installed is a plugin, a packaged set of skills, and a plugin from the Anthropic marketplace is a strong default rather than a final answer. The skills and connectors inside use a generic version of the workflow, while her team has its own templates, definitions and steps.

Any installed plugin can be shaped to match those. She goes to Customize → Plugins, selects the plugin and clicks Customize, then works with Claude to bring in her brief template and her team's definitions.